`/claude-api latency-optimize` is meant to deliver a shorter wait, so it steps aside when it finds Claude API traffic that nobody waits on. It tells the developer that this is the case and points to two better fits: the `/claude-api cost-optimize` subcommand and Batch Processing. Working out what people wait for is part of the profile that the latency workflow builds from the calling code and any timing logs.